A user-experience writer at a news app is collecting remarks from engineers who have put AI answers in front of large audiences. She cares less about benchmark scores than about whether readers liked how the answers sounded and whether they were fair-minded.

One such remark comes from Aarash Heydari, infrastructure engineer at Perplexity, in Anthropic's customer story about the conversational answer engine, which used Claude 3.5 Sonnet, Claude 3 Opus and Claude 3 Haiku. Heydari said, "Claude has consistently demonstrated a remarkable capacity for reasoning and provides well-balanced answers." On how the audience responded, Heydari added, "Our users like the tone in which Claude delivers responses." The writer gets three points from the engineer: strong reasoning, balance, and a tone that Perplexity's users liked.